A Microsoft 365 entry with no **Connect** button, in the list at claude.ai/customize/connectors/yours, is the sign that Microsoft sign-in has finished and the account is linked to Claude. Getting there starts at claude.ai/customize/connectors, the Connectors directory, where the user opens Microsoft 365 and selects a button such as **Add** or **Connect**. A prompt may offer **Work or school account** and **Personal account**, and the user picks the matching one before signing in. That sequence connects the Microsoft 365 connector.